An **Ineligible** badge on the **Enterprise Frontier Safeguards** card comes with its own explanation: the badge's tooltip says why the card is marked and what to do about it. One known case on Claude Platform on AWS, where the feature is in beta, is an existing workspace on **Legacy ZDR** (Legacy Zero Data Retention). A card that the Claude Console hides altogether is a different situation, and the step there is to contact your Anthropic account team.